**Q: In React, should the Zoom Video SDK client be created once when the component mounts and destroyed when it goes away? That's how I'd do it.**

That matches the React example in the partner-built Zoom plugin (anthropics/knowledge-work-plugins repository). A `useEffect` with an empty dependency array, which makes it mount-only, calls `ZoomVideo.createClient()`, awaits `init('en-US', 'Global', { patchJsMedia: true })`, and saves the client in state. Its cleanup function calls `ZoomVideo.destroyClient()`.

```typescript
useEffect(() => {
  const init = async () => {
    const zmClient = ZoomVideo.createClient();
    await zmClient.init('en-US', 'Global', { patchJsMedia: true });
    setClient(zmClient);
  };
  init();

  return () => {
    ZoomVideo.destroyClient();
  };
}, []);
```

Because `setClient` runs after the awaited `init`, the client appears in state only once initialization has finished. Note that `destroyClient()` is called on `ZoomVideo`, not on `zmClient`.